A piano-practice planner ran for months on an older Claude model, with a fixed allowance of tokens for reasoning about each student's week. In a test branch, the developer changes only the model to Claude Sonnet 5.6, and the Claude API answers with a 400 error.

The cause is the leftover `thinking` object. `thinking: {type: "enabled", budget_tokens: N}` is the form for older models, and Claude Opus 5.6, Claude Sonnet 5.6 and Claude Opus 5.5 all reject it. Those three models accept only adaptive thinking.

```typescript
// Older models only; returns 400 on Opus 5.6, Sonnet 5.6 and Opus 5.5
thinking: { type: "enabled", budget_tokens: N },

// Replacement
thinking: { type: "adaptive" },
```

Deleting the `thinking` line fixes it as well, since Opus 5+ and Sonnet 5+ default to adaptive. Swapping in `disabled` does not help, because these three models return a 400 for that value too.